**Annotated shift log: the night a CMEK key was switched off**

This invented log follows a Claude API workspace that uses a customer-managed encryption key (CMEK), a key kept in the team's key management service (KMS). Notes in italics explain the platform behavior behind each entry.

**22:10.** A KMS administrator disables the key, believing it unused.

**22:25.** Dashboards still show successful calls.
*Disabling a key can take up to 1 hour to apply, and requests in flight during that hour might still succeed.*

**22:40.** Our webhook endpoint receives an encryption key event.
*Organization webhooks (beta) on the Claude API can send an event after someone disables a key or removes Anthropic's access. Some cases send none, so the error rate deserves an alert too.*

**23:15.** Messages API calls are returning 400 with `cmek_key_disabled`.
*The key is now Unavailable. Within about an hour of a key being disabled, Anthropic can no longer decrypt the data it protects.*

**23:50.** The administrator re-enables the key in the KMS.
*Re-enabling a key, or restoring access that was removed, returns it to In use.*

**Later.** A second webhook event arrives, calls succeed, and protected data is accessible.
*The second event signals that the key works again.*

**Handover note 1.** We counted 412 failed requests, and the morning shift should resubmit them.
*Requests that failed while the key was disabled aren't retried after it is re-enabled.*

**Handover note 2.** A colleague asked whether the downtime extended data retention. It didn't.
*Disabling a key doesn't pause retention periods.*